**I assumed JQL only lets you filter on a custom field by its number. Do I really have to look up the ID every time?**

No, the number is only one of two options. In JQL, Jira's query language, a custom field can appear in a clause either as `cf[NNNNN]`, where NNNNN stands for the field's number, or by its name in double quotes, as in `"Custom Field Name"`. Both forms are listed in the JQL reference of the jira-api skill in Anthropic's claude-tag-plugins repository. The same Jira Cloud reference points out that a custom field's `id` is stable while its display name isn't, which matters if the query will be kept and reused.